**Q: Claude Enterprise IP allowlist: individual addresses only, or can I give subnets? IPv6 too?**

A: Subnets are fine. IP allowlisting on Claude Enterprise plans supports CIDR ranges, the notation that describes a whole block of addresses as a base address plus a prefix length. Two examples of supported ranges:

```
10.0.0.0/8
2001:db8::/32
```

The first is written in IPv4 form and the second in IPv6 form, so both styles are covered. You don't have to enumerate every address in a network one by one; describe each approved network as a CIDR range instead. IP allowlisting isn't available outside Enterprise plans.